# Claude Dashboards and Claude Motion compared

Anthropic introduced Claude Dashboards and Claude Motion together on October 8, 2026, each as an answer to a different gap in everyday work. The two share a division of labor: Claude makes the first version, and the person decides what gets shared.

| | Claude Dashboards | Claude Motion |
|---|---|---|
| Problem Anthropic cites | Questions about company data usually mean filing a ticket or writing SQL | Ideas that would land better in motion usually end up as another static slide |
| What Claude makes | A dashboard that stays current | An animated explainer |
| How the work is visible | Each chart shows the query behind it | Each animation is built as code that can be edited |
| Tools for further work | Amplitude, Grafana, Hex, Mixpanel, Omni, Perplexity, PostHog, Sigma | Adobe, Descript, HeyGen, Higgsfield, invideo, Luma AI, Runway |
| Listed as coming soon on October 8, 2026 | Databricks Genie, Looker, monday.com, Tableau | Canva, Captions |

The handoffs serve different purposes. A dashboard is sent to a business intelligence or analytics tool when a question needs deeper analysis, since Dashboards is meant to work alongside those tools. An animation is opened in one of the listed tools when the user wants to take it further.

Motion's editability follows from its method. Claude writes code that animates the user's own text, charts, shapes, and images, which leaves every word, number, and timing changeable. No video generation model is involved, so the animations include neither generated footage nor AI-generated people.